**Code review: a release script for a Claude Managed Agents project**

The pull request adds this script to automate releases with the `ant` CLI:

```bash
# release: update our agents and run them
ant apply --yes
```

**Comment 1: scripting the CLI is fine.** The `ant` CLI supports scripts and automation, and it can also be used from Claude Code, so this step has no need to stay manual. Make sure the machine has CLI version 1.30.0 or later, the minimum for `ant apply`, the command that keeps Claude API resources in sync with files in the repository.

**Comment 2: keep `--yes`, and add the directory.** With no terminal attached, `ant apply` cannot ask for confirmation, so it prints its plan of changes and stops unless `--yes` is passed. The bare form has a gap, though. It reconciles only the files already tracked in `claude-lock.json`, the lockfile that records which resource each file created, so a newly added agent file would be skipped. Name the project directory:

```bash
ant apply --yes .
```

**Comment 3: the script's comment promises too much.** This command creates and updates resources. Running an applied agent is done by starting a Managed Agents session, either from the `ant` CLI or from an SDK. Please reword the comment, or add the session as a separate step. If our application already uses an SDK, the session can be started there instead of in this script.

**Comment 4: save the lockfile.** Commit the updated `claude-lock.json` at the end, even if the apply failed partway, since a partial apply still records whatever it created.

**Comment 5: avoid overlapping runs.** The built-in guard stops a second apply only for the same user on the same machine with the same lockfile. Anything broader has to be serialized by us.